# Questions and answers: Claude Tag and Code Review in the Claude Code 2.1.268 changelog

The changelog entry for Claude Code 2.1.268 includes items for Claude Tag, which works in Slack, and for Code Review.

**Does Claude Tag remember notes across public Slack channels?**
No longer. Each public channel now keeps its own notes, and Claude does not recall notes it saved in other public channels. Workspace notes stay shared.

**How can a user tell why Claude Tag did not perform an action?**
Its explanation now identifies the cause. Claude says whether it was stopped by a permission check, by its own decision to confirm first, or by missing access.

**What made Claude Tag's replies faster?**
Claude now runs several read-only lookups at once instead of one after another. Examples are searching Slack, reading a thread and finding people.

**Did the formatting of replies change?**
Sentence-length comparisons now come as lists instead of wide tables that scroll sideways, and long table cells wrap.

**Why does Code Review still count a finding as open after someone replied to it?**
A reply alone does not close it. Resolving the finding's thread is what stops later reviews from counting it as open. Follow-up reviews now carry a note saying so under the list of still-open findings.